"MCPs are fundamentally changing how we build technology for advisors," said one quote in Anthropic's announcement of Claude for Financial Advisors. The quoted firm had Claude and Zocks, the AI meeting assistant for financial advisors, integrated directly into its stack. It reported that problems which once required months of configuration and dependence on outside partners could increasingly be solved by its own development team.